Mei, a product manager at a podcast app, asks Claude for a year of retention broken out by country and device. Claude replies that Amplitude returned HTTP 429.

That status is a rate-limit error. With the API key route of the Claude Tag Amplitude connector, Claude calls Amplitude's REST APIs, and Amplitude rate-limits them per project. There is a cap on concurrent requests and an hourly budget in which queries that span more days or segments cost more. Claude's queries draw on the same budget as the project's other API clients, so the team's other integrations count against it too.

Mei has three options: narrow the date range, drop a group-by such as device, or ask again later. Amplitude's Dashboard REST API documentation at `https://amplitude.com/docs/apis/analytics/dashboard-rest` lists the current limits.